**Settings > Code and saved personal environments**

**Settings > Code** is where a member's personal Claude Code cloud environments remain saved after the organization turns personal environments off. A personal environment is an Anthropic-hosted environment belonging to one person, such as that person's **Default**. While a Team or Enterprise Owner has them turned off, new cloud sessions can't start in them, but the environments themselves are kept.